The core rule of the "Absent is not zero" file in Anthropic's Small Business plugin reads: "Before reporting any figure, ask what would make it look like this if the business were fine, and what would make it look like this if the data were broken. If you cannot tell the two apart, say so instead of picking one." It applies to the plugin's skills, which report figures drawn from connected business tools and uploaded data.